The `developer` and `user` roles limit what a person can reach through the Files API on a self-hosted Claude Managed Agents server, where that API is in preview. Someone with either role reaches only two groups of files: the ones that they uploaded themselves, and the files of sessions that they can read. Administrators and the server API key, by contrast, reach every file.